Tom, a client service associate, sees that some requests to the portfolio system were answered while others failed. He needs to know whether the failed ones mean the household has no such data.

They don't. Under the pre-meeting skill of Anthropic's Claude for Financial Advisors plugin, a subagent read in which some calls were answered and others returned an error comes back with the status `OK`. Its filled fields go into the prep doc as returned and are never marked pending.

For a field that failed, the read writes "— not available ([connector] returned an error: …)", where the connector is the link to the third-party system. The skill has Claude enter that field in the prep doc as "— pending [connector]", with the error quoted. The reason is that an error says nothing about what the connector holds.